Requests made by the Anthropic Terraform provider's memory data source always carry `managed-agents-2026-04-01` in the `anthropic-beta` header, along with whatever the provider's own `betas` contain. To send further values in that header for this data source, a configuration lists them as strings in the optional `betas` argument of `anthropic_beta_bedrock_memory`. The listed values supplement the other two sets and do not replace them.